**`--approve-harness`: what am I actually approving?**

The current state of your harness files. In the `/claude-api hillclimb` workflow, those are the runner script, the grader and any other file the eval command executes, listed in `_state.json.harness_paths`. When you run the eval runner with `--approve-harness`, you accept those files as they stand. If one of them changes afterward, the runner won't start until you run it with the flag again.

The point is visibility. Without the gate, an unreviewed edit to the grader would give you a silently different eval. With it, that edit shows up as a stopped round. Review the change before you re-approve, and remember that the gate detects changes only in the files it digests.